**Q: I'm on Windows with Claude Code Desktop. If I run a Code session "in WSL," is it really running on Linux, or is it just pointing a Windows process at my Linux files?**

It really runs on Linux. On Windows, the Code tab in Claude Code Desktop can run a session inside a WSL 2 distribution (a Linux install under Windows Subsystem for Linux) instead of on Windows itself. Three things move into the distribution: the session's Claude Code process, the tools it uses, and git. They use the distribution's Linux toolchain and native Linux paths, so the session works in the same environment your project targets. This applies to WSL 2 only; WSL 1 isn't supported.